**Decision guide: which Claude Code capabilities belong in an engineering role?**

On the Claude Enterprise plan, custom roles split coding features into separate capabilities, each of which a role can grant or restrict. The choices apply to members whose role is set to "Custom," and only for features enabled at the organization level.

**They need Claude Code itself.** Grant *Claude Code*, the capability that provides access to it.

**They want faster model options in Claude Code.** Add *Fast mode*.

**They should run sessions in the cloud.** Grant *Claude Code cloud sessions*. Think before leaving this one off, because two other things depend on it: without it, users can't use Claude Code remote control and can't start fixes in Claude Security.

**They want to steer a session on their own computer from elsewhere.** Grant *Claude Code remote control*, which lets members control locally running sessions from claude.ai/code or Claude Mobile. Although the session runs on the member's machine, this capability requires Claude Code cloud sessions, so grant the pair.

**They find and fix security vulnerabilities in code.** Grant *Claude Security*, and include cloud sessions if they need to start fixes.

**They take on very large tasks.** Grant *Claude Code dynamic workflows*. Dynamic workflows let Claude carry a big engineering job, such as a migration, an audit, or a codebase-wide bug hunt, from start to finish within one session. Weigh the cost: a run can last for hours and consumes more tokens than a typical session.